"Advancing Claude for Financial Services," an on-demand webinar on claude.com, addresses two kinds of viewers: people who are evaluating AI for their team and people who are scaling deployments they already have. According to Anthropic, both groups will leave with practical insights on achieving measurable outcomes in four areas, namely deal execution, investment analysis, risk management, and operational efficiency.